**When Managed Agents tries MCP authentication again**

A failed login to an MCP (Model Context Protocol) server is not final for a Claude Managed Agents session. If the credential held in the session's vault (the credential store) was invalid for a server that the agent declared, the session exists anyway and the platform makes a new attempt later. That retry is tied to a change in session state: it happens the next time the session leaves idle and begins running, the transition written as `session.status_idle` -> `session.status_running`.